Rolling out Claude Code managed settings for the first time to a machine with the Desktop app, for instance to keep a 1M auto-compact window through `modelSettings`, calls for two extra checks. One concerns Windows: Desktop disables WSL sessions on managed devices, so allow them if your Desktop users work in WSL. The other is making sure Desktop's own policy continues to apply, which you do by setting `parentSettingsBehavior` to `"merge"`.